Filling a Canva brand template (Enterprise tier) means sending values under field names such as `Headline`, as the canva-creator skill in Anthropic's small-business plugin shows:

```
POST /autofills
{
  "brand_template_id": "<template_id>",
  "title": "Summer Sale — Post 1",
  "data": {
    "Headline": { "type": "text", "text": "Summer Sale: 30% off candles" },
    "ProductImage": { "type": "image", "asset_id": "<uploaded_asset_id>" }
  }
}
```

When a name does not match the template's fields, the skill's Canva Connect API reference says to call `GET /brand-templates/{id}` and read `dataset[].label` again. It lists this mismatch under the error code `AUTOFILL_FIELD_NOT_FOUND`.